Four situations call for more than copying down what the fingerprint command prints before you remove a Claude Enterprise MCP tunnel install. A certificate authority (CA) can still be served after a return to the old CA, or by an install with no printed output, and both must be written down. Mid-replacement installs need the old fingerprint from your records alongside any new one. Added Docker Compose hosts take every fingerprint of the first host supplying their certificate. Together these complete the CA fingerprint record.